**Following the terminal's colors and ranking skills by size**

Having Claude Code follow a terminal's dark/light mode became possible in version 2.1.111, dated April 16, 2026, by opening `/theme` and choosing the option labeled "Auto (match terminal)". A separate need, ordering skills by how many tokens they were estimated to use, was handled in the same update. Inside the `/skills` menu, the `t` key switched that token-count ordering on and off.